A monetization designer plans to sell mystery chests for gems in her studio's next update. Before the legal meeting, she wants a preview of the topics likely to come up.

The launch-review skill in the product-legal plugin of Anthropic's claude-for-legal repository has a sector overlay for gaming, loot boxes and in-game currency. It exists because the skill's base 8-category framework is enterprise-SaaS-shaped. The overlay tells Claude to surface these regimes before calibrating severity:

- loot-box odds disclosure (CA AB 2476-style, and Chinese, Korean, Belgian and Dutch regimes)
- ESRB / PEGI descriptors (In-Game Purchases, Loot Boxes, Real Gambling)
- state gambling law (games-of-chance vs. games-of-skill lines, sweepstakes promotions law)
- FTC dark-patterns guidance
- platform-store policies (Apple, Google, console)

Platform rules cited without fetching the live page are tagged `[platform policy — verify against live docs]`. The resulting review is a draft for an attorney to verify.